**A handful of our Claude API tasks take far longer than the rest. I'm inclined to add retries today and investigate later.**

Reverse the order. Limits, retries and hedges are the levers for the slowest tasks (p99), and which one fits depends on why those tasks are slow. Pull the slow runs and find the cause before choosing. Even among limits, the cause decides the unit: a loop that won't finish points to limits on calls, replies that run long point to limits on tokens, and a waiting user points to limits on seconds. A stalled call needs a stop enforced from outside the model, because a count that Claude merely sees doesn't hold then. A retry chosen blind may not address your cause at all.